**New to this. What is Zoom MCP actually useful for in the Zoom plugin for Claude?**

The `zoom-mcp` skill in the partner-built Zoom plugin, part of Anthropic's knowledge-work-plugins repository, names four jobs that suit Zoom MCP (Zoom's Model Context Protocol surface). The first is semantic search across meetings. The second is retrieving assets linked to a meeting, and the third is retrieving recording resources. The fourth is creating Zoom Docs from Markdown. Three of the four are about finding or fetching meeting content, and one produces a document. Creating, updating, listing and deleting meetings are not on this list, because the current Zoom MCP surface has no deterministic tools for them; the skill assigns that work to the Zoom REST API.